One vendor can appear under several names: the trade name "Google" and the legal name "Alphabet Inc.", or the abbreviation "AWS" and "Amazon Web Services" in full. Parent and subsidiary relationships add further variation. Anthropic's Legal Productivity Plugin addresses this in the first step of its vendor-check skill, which directs Claude to account for such variants and to request clarification of an ambiguous name. The skill also has Claude ask, for vendor groups, whether the check covers one specific entity or the whole group.